**Q: I've been treating the version header as mandatory on every Claude API call. Is it required when I delete someone from an RBAC group, and what value goes in it?**

On the Remove RBAC Group Member endpoint, `anthropic-version` is an optional string header, so it is not mandatory there. Anthropic's example request does send it, with the value `2026-10-21`:

```bash
curl https://api.anthropic.com/v1/organizations/rbac_groups/$RBAC_GROUP_ID/members/$USER_ID \
    -X DELETE \
    -H 'anthropic-version: 2026-10-21' \
    -H "Authorization: Bearer $ANTHROPIC_API_KEY"
```

This endpoint is part of the RBAC Groups API, which only Claude Enterprise organizations can use. It cannot change groups provisioned by an identity provider (source type `"scim"`).